The end product of the clinical-trial-protocol skill in the anthropics/healthcare repository is a markdown document, which the skill's notes for Step 5 consider production-ready and suitable for version control. Its content remains a draft that does not constitute regulatory approval, medical advice or a final study protocol. This final deliverable is the file that Step 5 builds by concatenating the three section files, `waypoints/protocol_complete.md`.